**`toggleMute` in the Zoom plugin's Vue 3 Video SDK example**

`toggleMute` is the function behind the Toggle Mute button in the Zoom plugin's Vue 3 component for the Zoom Video SDK. It does nothing if the media stream is missing. With a stream, it checks `isAudioMuted()`, then awaits `unmuteAudio()` when audio is muted and `muteAudio()` when it is not.

```typescript
const toggleMute = async () => {
  if (!stream.value) return;
  const muted = stream.value.isAudioMuted();
  if (muted) {
    await stream.value.unmuteAudio();
  } else {
    await stream.value.muteAudio();
  }
};
```